**Recipe: the recovery pass, with a reason for each step**

Run this pass when a client for Claude Managed Agents (beta, header `managed-agents-2026-04-01`) reconnects to a session with async tools. Its output is the set of tool calls that still need the client's answer.

**Read.** List the threads, then list each thread's events from the start. *Reason:* a call can wait on you while its thread is `running`, so the latest idle event might omit it. An event can also become readable after one that follows it, so resuming from your last-read event is unsafe.

**Collect.** Take every custom tool call and every call whose `evaluated_permission` is `ask`, one entry per call. *Reason:* the primary thread lists its subagents' calls too.

**Remove answered calls.** Drop a call with a result on the thread that made it, and a built-in or MCP call with a confirmation on that thread.

**Remove by thread state.** Drop calls made by a `terminated` thread, which accepts no further input. Drop calls made by an idle thread whose latest `session.thread_status_idle` event has `retries_exhausted`, matching event to thread by `session_thread_id`. *Reason:* the server closes those calls when the thread next runs.

**Compare with your record.** A call you recorded as started is never started again. Send its result when you have it, or, if the work was lost, an error result saying that the outcome is unknown.

**Answer the rest.** A custom tool call you already allowed still shows `ask`. Run it and return a custom tool result, with no second confirmation.

Field spellings differ by SDK: `evaluatedPermission` in Java and PHP, `EvaluatedPermission` in C# and Go; `sessionThreadId` in Java, `sessionThreadID` in PHP, `SessionThreadID` in C# and Go.